Student-ready course pages need clean formulas, professional formatting, colored boxes and good typography, and handwritten math notes have to be typeset to get there. An instructor can skip the manual work by uploading photos of those notes and describing the desired materials in a chat. What comes back from Claude is a complete LaTeX document with all of those elements, ready to print as a PDF.